**Q: We set a custom traces URL on our Claude API telemetry destination a while ago, and now the collector uses the standard path. How do I undo it, and will I have to re-enter the auth header?**

Update the destination with `traces.endpoint_url` set to `null`:

```json
{"traces": {"endpoint_url": null}}
```

On update, `null` removes the custom URL, and the Claude API then posts traces to the destination's `endpoint_url` with `/v1/traces` appended. Your auth header survives, because a change of `traces.endpoint_url` alone keeps the registered headers.

On create, through the beta endpoint `POST /v1/organizations/telemetry_destinations`, `null` has a simpler meaning: it is the same as leaving the field out, so the new destination has no custom traces URL from the start.